**Client tools and server tools on Claude Platform**

Tool use, which many developers know as function calling, is the Claude API feature that connects Claude to external tools and APIs. A tool is a function that Claude can ask to have run. Some tools are written by the developer and others are supplied by Anthropic. Claude reads the user's request alongside each tool's description and decides from those two things when a call is warranted. The call comes back in structured form, and either your application or Anthropic carries it out.

The main dividing line between tools is the place where the code executes. A *client tool* runs inside your application. A *server tool* runs on Anthropic's infrastructure.

The client category has two kinds of members. The first is the user-defined tool, such as a weather lookup that you describe yourself. The second is a tool whose schema Anthropic has defined, such as `bash` or `text_editor`. An Anthropic-defined schema does not make a tool a server tool: when Claude calls `bash`, your application still performs the operation and reports the outcome.

Server tools include `web_search`, `web_fetch`, `code_execution`, and `tool_search`. Anthropic runs these, so the results reach you directly and you write no execution handling. One condition limits that statement. When Claude calls a server tool in the same group of parallel tool calls as one of your client tools, you cannot count on the result simply arriving that way.